A source identity names the kind of work Anthropic is doing when it assumes one of your IAM roles for Amazon S3 customer-owned storage, part of the Enterprise Frontier Safeguards beta. It appears on every AWS CloudTrail record of a role being assumed. The value isn't limited to that first record: each call made afterwards in the same session carries it as well.